While building a code-review helper in Ruby, a developer copies field names from a colleague's notes written for another language. The notes call the agent's instructions `system` and the sending method `send`, and she wonders whether Ruby spells them the same way.

It does not. The Anthropic Ruby SDK writes these two names with a trailing underscore, as `system_:` and `send_(`. The underscore avoids shadowing Ruby's own `Kernel#system` and `Kernel#send`. Both forms are used throughout Claude Managed Agents code in Ruby. Updating her existing agent's instructions looks like this:

```ruby
updated_agent = client.beta.agents.update(
  agent.id,
  version: agent.version,
  system_: "You are a helpful coding agent. Always write tests."
)
```

The same `system_:` keyword sets the instructions in `client.beta.agents.create`. Ruby names for Managed Agents should be taken from the Ruby SDK itself, without extrapolating from cURL shapes or from another language's SDK.